Unrounded, unconverted figures are what Claude must save when it collects quarterly financials for an earnings preview, and it must save them as soon as each line item call comes back. Every row has a ticker, period, line item, value and source, the last being the exact MCP function call with its parameters:

```
ticker,period,line_item,value,source
D,Q1 2025,diluted_eps,-0.11,get_financial_line_item_from_identifiers(identifier='D',line_item='diluted_eps',period_type='quarterly')
```

S&P Global's `earnings-preview-single` skill, in its plugin in Anthropic's anthropics/financial-services repository, sends these rows to `/tmp/earnings-preview/financials.csv`.